A legal operations manager is asked which kinds of AI projects her company permits. She has firm opinions, but the team has never formally approved or turned down a single proposal, and she wonders what will be written down as the company's position.

The cold-start-interview skill in the ai-governance-legal plugin, part of Anthropic's claude-for-legal repository, covers this. During setup it builds a use case registry, the list against which proposed AI uses are later triaged as approved, conditional or not approved. Claude is told not to write that registry from generic positions. If the team has never formally approved or rejected a use case, Claude must say so in the plugin config with this marker:

```
[POSITIONS FROM INTERVIEW — these reflect stated preferences, not formally reviewed policy. Treat as starting points.]
```

Her opinions get recorded, labeled as preferences that no formal review has confirmed.